A stream that returns thinking summaries but never a token estimate, despite the `thinking-token-count-2026-05-13` beta header, can be explained by the model. On the Claude API, models other than Claude Opus 5.6 and Claude Sonnet 5.6 send the approximate reasoning-token counts with every `display` value apart from `"summarized"`. Claude Opus 5.6 and Claude Sonnet 5.6 have no such restriction and send them whatever `display` is set to, `"summarized"` included. The counts travel in the `estimated_tokens` field of `thinking_delta` events.